The brand skill, part of the Greenhouse plugin in the Claude marketplace, gives the Greenhouse look to anything shown beyond plain prose. Its description names markdown tables, SVG and Mermaid diagrams, and charts. Larger outputs are covered as well: HTML pages and artifacts, documents, slide decks and spreadsheets.